**Q: What's the `2 idle agents` row in my Claude Code agent panel? Five of my teammates are idle.**

That row is a collapsed group. In Claude Code's experimental agent teams, when more than three teammates are idle at the same time, the first three keep their rows and the rest fold into a single row that counts them. With five idle, two are folded, which gives `2 idle agents`. To see them individually, select the row and press Enter. Pressing Esc collapses them again. Teammates that are working keep their own rows, and so does the teammate you're currently viewing.